**The dream finished, yet my memory store looks exactly the same. Did it do anything?**

You are probably looking at the input store, which is supposed to be unchanged. A dream in Claude Managed Agents (a research-preview job that reorganizes agent memory using past session transcripts) never modifies the store you pass in. The workflow clones it and delivers the result as a separate output memory store.

Find that store's ID in the dream's `outputs` array (`Outputs` in C# and Go). Once `status` is `completed`, the entry references a fully populated store that you can review with the Memory Stores API or in the Claude Console. Attach it to future sessions if you like the result. Otherwise delete or archive it, and the original remains as it was.